Members of Daffy in the US are the people who can check their donor-advised fund, donations and charities from Claude. An account with Daffy, whose site is daffy.org, is a requirement. The Claude marketplace listing for the Daffy MCP plugin puts it this way: "You'll need a Daffy account (daffy.org). Available to Daffy members in the US."